Claude models differ in the thinking types they support; some have only extended thinking and reject adaptive thinking. A developer troubleshooting a Claude API request can look up the accepted values for the model in use instead of guessing. The information comes from the Models API, in the field named `capabilities.thinking.types`.